**Streaming code execution in the Claude Messages API**

The code execution tool runs Bash commands and file operations for Claude in an Anthropic-hosted sandbox. Setting `"stream": true` on the request delivers execution events while they happen, and the two halves of a call travel differently: the input comes in pieces, and the result comes at once.

A call opens with `content_block_start`, announcing a `server_tool_use` block that names the sub-tool. The command follows as partial JSON in `content_block_delta` events whose delta type is `input_json_delta`.

```sse
event: content_block_start
data: {"type": "content_block_start", "index": 1, "content_block": {"type": "server_tool_use", "id": "srvtoolu_xyz789", "name": "bash_code_execution"}}

event: content_block_delta
data: {"type": "content_block_delta", "index": 1, "delta": {"type": "input_json_delta", "partial_json": "{\"command\": \"python analyze.py\"}"}}
```

The stream then pauses while the sandbox runs the command. When it finishes, one further `content_block_start` carries the complete result:

```sse
event: content_block_start
data: {"type": "content_block_start", "index": 2, "content_block": {"type": "bash_code_execution_tool_result", "tool_use_id": "srvtoolu_xyz789", "content": {"type": "bash_code_execution_result", "stdout": "   A  B  C\n0  1  2  3\n1  4  5  6", "stderr": "", "return_code": 0, "content": []}}}
```

All of `stdout`, `stderr`, `return_code` and `content` are present in that single event, so a client has no output deltas to assemble. The result's `tool_use_id` matches the `id` of the opening block.

One case separates a call from its result further. If Claude invokes a client tool (a tool your own application executes) alongside code execution, the API returns the code execution call without its result. A later response contains it, once you have sent back the `tool_result` blocks for your client tools.